**`scripts/sample_size_calculator.py` and time-to-event endpoints**

`scripts/sample_size_calculator.py` is the sample size calculator of the clinical-trial-protocol skill in Anthropic's life-sciences repository. The skill notes that the calculator may not support time-to-event endpoints, which measure survival or time to progression. If the primary endpoint is of that type, Claude is told to use a pattern-based approach drawn from similar trials found in the skill's Phase 1, and to add a disclaimer.